**Q: I thought `tunnel-ca` was where the installer puts the certificate authority for a Claude Enterprise MCP tunnel on Helm, but we don't have that Secret. Where is the CA?**

It's in the `mcp-tunnel` Secret, where setup stores the certificate authority (CA) and the server certificate. `tunnel-ca` is for a CA of your own. The usual names are:

| Secret | Contents |
| --- | --- |
| `mcp-tunnel` | CA and server certificate, stored by setup |
| `tunnel-ca` | Your own CA |
| `tunnel-tls` | Your own server certificate |
| `tunnel-connect` | Connect token |
| `tunnel-setup` | Setup token |

A name changes when you replace a connect token or your own CA, so check `kubectl -n mcp-tunnel get secrets` before you delete credentials after a compromise.